The Ninout connector is a plugin listed in the Claude marketplace and is the official connector for Ninout, the platform behind three services: Ask One, CREATIVE SURVEY, and Fan Fan Fan. With it, a user designs, builds, publishes, and analyzes forms entirely through conversation with Claude. No admin screen is required for any of these steps, since the work happens in the chat itself.